Not every custom tool can be handed to the scripts Claude runs. When picking which tools to expose through programmatic tool calling on the Claude API, where Claude's code in the code execution container calls your tools in loops or batches, set aside any tool that relies on structured outputs' strict mode. The marker to look for is `strict: true`, and tools that set it are unsupported for programmatic calls. The feature itself needs the code execution tool at version `code_execution_20260120` or newer.